**Managed Agents additions in Anthropic C# SDK 12.52.0, 12.55.0 and 12.56.0**

- `stop_details` and a refusal stop reason were added to Managed Agents session idle events in version 12.52.0 (2026-09-30), which also added repository error types to session errors.
- Workflows, multiagent configuration and thread status filtering were added in version 12.55.0 (2026-10-09).
- `execution_identity` was added to Managed Agents agents in version 12.56.0 (2026-10-14).